# HIPAA and FERPA restrictions take priority over content mode

A HIPAA or FERPA data-handling restriction with Anthropic limits what the organization's Claude API OpenTelemetry destinations export. The destination's content mode no longer decides the outcome: with either Metadata only or Full content selected, only metadata goes out. Three items are left out as well:

- `user.id`
- the `custom_id` of batch requests
- refusal categories

The scope is destinations. Spans that the Anthropic SDK emits from your application aren't affected by the restriction.